In the middle of a contract review for one client, a small-firm lawyer takes a call from a new one and pauses to open a file for them. She wants to know whether doing so will move her off the review she has not finished.

It is not meant to. In the ip-legal plugin from Anthropic's claude-for-legal repository, `/ip-legal:matter-workspace new <slug>` runs an intake interview, and the matter-workspace skill then tells Claude to produce three files in `matters/<slug>/`. Claude writes `matter.md` from the skill's template, seeds `history.md` with a single "Opened" entry and creates an empty `notes.md`.

The skill tells Claude not to auto-switch to the new matter. Claude asks whether she wants to switch now and offers the command:

```
/ip-legal:matter-workspace switch <slug>
```

Until she switches, the active matter stays the one for her contract review.